**What goes into the "product management operating system" exercise in the Founder's Playbook?**

It is an exercise from the Launch stage chapter of Anthropic's Founder's Playbook, and it begins with asking Claude to design a lightweight system with four parts. These are a defined sprint cadence, a minimum spec template, a bug triage decision tree, and a weekly metrics brief that pulls from your actual data sources. With the design in hand, you set up Claude Cowork to implement and run the system's recurring operational elements, such as scheduling, routing and report compilation. Those elements are meant to happen on schedule without the founder.